# Worked example: reading `endpoint_changes` for a Claude Desktop update

An administrator replaced the organization's Claude Desktop deployment configuration, and the Compliance API feed (`GET /v1/compliance/activities`) returned this activity. It is an excerpt, with made-up hosts and names.

```json
{
  "type": "claude_desktop_deployment_configuration_updated",
  "status": "active",
  "version": 5,
  "endpoint_changes": [
    {"setting": "inference.baseUrl", "previous_host": "gw-old.example.com", "host": "gw.example.com:8443"},
    {"setting": "otlp.endpoint", "previous_host": "otel.example.com", "host": ""},
    {"setting": "mcp.managedServers[\"wiki\"].url", "previous_host": "", "host": "mcp.example.com"},
    {"setting": "inference.credential.oidc.issuer", "previous_host": "id.example.com", "host": "id.example.com"}
  ]
}
```

**Header.** `"active"` means that members' desktop apps receive this configuration. Versions begin at 1 and rise by one per content or status change, so version 5 follows four such changes.

**The array.** It lists endpoint settings whose value was added, changed or removed. These include the inference endpoint, identity provider endpoints, the telemetry collector, managed MCP servers, and banner links, both organization-wide and per group. On the first version, the array lists every endpoint setting that the configuration states.

**Entry 1.** The inference endpoint moved. Hosts are written as a lower-case host name or IP literal, with a port only when it is not 443, which is why `:8443` appears.

**Entry 2.** An empty `host` means that the update removed the setting, or that its value has no recognisable host name.

**Entry 3.** An empty `previous_host` means that the setting was not set before, or that its stored value had no recognisable host name. The path names a list element in brackets by its JSON-quoted name, here the server `"wiki"`.

**Entry 4.** Equal hosts mean that another part of the URL, such as a tenant path, changed. The new path is not shown, because these fields never hold a path or query string.